# How to bring a stopped session back in openshell-policy

In the openshell-policy reference from anthropics/claude-quickstarts, a stop is a ledger entry that makes the dispatcher refuse Claude Managed Agents sessions whose tools run in OpenShell sandboxes. Lifting one involves cleanup at the Managed Agents API as well.

**1. Know what the refusal left behind.** When a session is refused, the poller asks for a graceful stop of its work item. No worker remains to finish that stop, so the item stays `stopping`, and the session stays parked on the tool call it was refused on. Waiting did not help in testing: nothing queued the session again within nine minutes.

**2. Run `agentpolicy resume` with the same scope as the stop.** It needs your API credential for the cleanup. Listing work items is the worker's route, so `resume` finds the sessions through the ledger, where `agentpolicy stopped` wrote a `refused` entry naming the session's environment for each refusal.

**3. Check the `release` entries.** `resume` reads each covered session's work item, force-stops those still `stopping`, and sends each of those sessions `user.interrupt` to close the open tool call. Each step gets a `release` entry. The interrupt cuts off no work, because no worker serves a refused session.

**4. Send the next message.** It now runs.

**5. Expect a fresh sandbox.** A stop replaces a running sandbox's network rules with none. A sandbox left without the base rules is replaced rather than reused, so the session's own grants (access approved for that session) and its `/workspace` are gone.

A stop recorded while a sandbox was still being made also takes effect, because the dispatcher checks for stops again just before the worker starts.